A freelance developer, Tomasz, is adding video sessions to a fitness studio's React Native app. Before touching chat or recording, he wants to know which pieces form the central layer of the library, so that he studies those first.

His answer is in the React Native module map of the video-sdk skill in the partner-built Zoom plugin, part of Anthropic's knowledge-work-plugins GitHub repository. The map calls this layer the core wrapper of the Zoom Video SDK for React Native. It consists of one native module and a group that the map labels provider/hooks modules:

- `native/ZoomVideoSdk`
- `ZoomVideoSdkProvider`
- `hooks/useZoom`
- `hooks/useSdkHandler`
- `hooks/useSdkEventListener`

Those five names are Tomasz's starting list. The map keeps them apart from its two other areas, the helpers and the types and enums.